Analysts using a market-research tool report that some long, search-heavy reports stop partway with no conclusion. The developer's workaround has been to discard the output and ask the question again from scratch.

The stop reason is worth checking first. With server tools such as web search, which Anthropic runs, the Claude API executes tool calls in a server-side agentic loop. On a long-running turn the API might pause that loop and return `stop_reason: "pause_turn"`. Such a response is an unfinished turn that can be continued.

To continue, send another request that passes the paused response back as-is, as an `assistant` message after the original user message, with the same tools. In Python the added message is:

```python
{"role": "assistant", "content": response.content}
```

The content should not be trimmed or rewritten. Claude then continues its turn, and the research tool gets the rest of the report.